The business-pulse skill in Anthropic's small-business plugin warns, in its `gotchas.md` file, that QuickBooks can return empty results, a sync-in-progress state or an auth error without throwing a hard exception. If that silence is treated as "no data," the pulse (the skill's business briefing) skips its Cash section entirely and never tells the owner. The owner then assumes the business has no QuickBooks data. In the file's Bad example, the owner spends 10 minutes reconnecting QuickBooks before realizing it was connected all along and only in a transient state.